**Twelve modules, one "Test writer" agent definition. Must I clone the agent twelve times?**

One definition and one roster entry cover it. A Claude Managed Agents coordinator (beta) can spawn each rostered agent many times, every copy in its own thread with a fresh context window. With the Python SDK, pass this to the coordinator's `client.beta.agents.create()` call, where `test_writer` is the agent you created:

```python
multiagent={
    "type": "multiagent_20261001",
    "subagents": {"type": "enabled",
                  "predefined_agents": [test_writer.id],
                  "inline_agents": {"type": "disabled"}},
}
```

Tell the coordinator in its `system` prompt how many to run at once. The ceiling is 25 child threads per session, idle ones included, so twelve copies fit as long as earlier threads leave room. Archive finished threads when a long session needs more.